**Q: To fetch one call record from Zoom's Auto Dialer, I just add the ID onto `/dialer/call-history`, right?**

No. The by-ID endpoint is spelled differently. The Zoom Auto Dialer API has two endpoints under its Call History & Reporting tag, as listed in the Auto Dialer reference of the Zoom plugin (a partner-built Claude plugin in anthropics/knowledge-work-plugins):

```
GET /dialer/call-history
GET /dialer/call-histories/{callHistoryId}
```

The first, Get Call History, has the operation ID `GetCallHistory` and uses the singular `call-history`. The second, Get Call History by ID, has the operation ID `GetCallDetailsbyCallID` and uses the plural `call-histories`. A path built by appending an ID to the singular form is not in the inventory. Both endpoints sit under the base URL `https://api.zoom.us/v2`.